**Tasks, shell snapshots and backups under retention cleanup**

Three folders in the Claude Code home directory, `~/.claude/backups/`, `~/.claude/tasks/` and `~/.claude/shell-snapshots/`, were brought under retention cleanup in release 2.1.117. They were added to the existing coverage rather than replacing it. The mechanism that now reaches them is the retention sweep governed by `cleanupPeriodDays`.